# How to serve protected resource metadata for a Claude connector

When an MCP server with lazy authentication (sign-in deferred until a protected tool is called) answers with `401`, Claude has to learn where the user signs in. It follows the `resource_metadata` URL in the `WWW-Authenticate` header to an RFC 9728 document called the protected resource metadata, reads the authorization server listed there, and fetches that server's RFC 8414 metadata for the `/authorize` and `/token` endpoints. These steps set up the first document, using TypeScript and Express.

1. **Build the document.** Set `resource` to your MCP endpoint URL. It must match the MCP URL that the user adds in Claude. Set `authorization_servers` to your real issuer.

2. **Serve it at two paths.** Use `/.well-known/oauth-protected-resource/<your-mcp-path>` and the bare `/.well-known/oauth-protected-resource`. If the MCP URL has a path such as `/mcp`, clients try the path-suffixed form from RFC 9728 section 3.1 first.

```ts
function protectedResourceMetadata() {
  return {
    resource: `${BASE_URL}/mcp`,
    authorization_servers: [BASE_URL],
    bearer_methods_supported: ["header"],
  };
}

app.get("/.well-known/oauth-protected-resource", (_req, res) => {
  res.json(protectedResourceMetadata());
});

app.get("/.well-known/oauth-protected-resource/mcp", (_req, res) => {
  res.json(protectedResourceMetadata());
});
```

3. **Check what `authorization_servers` points to.** The code above comes from the example Express server for lazy authentication, which lists its own `BASE_URL` because it acts as its own authorization server, with stub `/authorize` and `/token` handlers. Once you replace that value with a real issuer, delete the two stubs.